"Claude will feed back the top 10 decisions I need to make this week, flag topics for my 1-on-1s with team members, and surface cross-functional updates," revenue leader Franz-Josef Schrepf said in an Anthropic case study. Other groups gain from conversations they missed: ideal customer profile patterns go to business development reps, competitive intelligence goes to product marketing, and feature requests land on Linear tickets automatically, carrying deal sizes and customers' exact words. All of it comes from the Claude Code call intelligence workflow at OpusClip.